**`invalid_client` in Claude Platform OAuth**

`invalid_client` is the app authentication error of Claude Platform OAuth (beta). The pushed authorization request (PAR) and token endpoints return it when the client ID is unknown or when the client assertion, the JWT that your identity provider signs, failed a check. For those endpoints, the app's **Client authentication history** in the Claude Console says which check failed. The revocation endpoint returns `invalid_client` too when it can't authenticate the app, but that history doesn't record it, so check the assertion against the required claims.